A Claude Cowork skill, a reusable folder that teaches Claude a specific kind of work, can include four kinds of files. Instructions, kept in the `SKILL.md` file, tell Claude what to do. Assets supply the raw materials. References show what good output looks like. Scripts let Claude run the repeatable parts of the process the same way every time. Working together, these files encode a real process well enough that Claude can run it as the team would.